**Mock interview: handling refusals from Claude Fable 5.2 in Java**

*Interviewer: Your service calls the Claude API through the Claude Java SDK. How does your code learn that a request was refused, and why?*

I check whether `stopReason()` equals `Optional.of(StopReason.REFUSAL)`. In that case the response includes `stopDetails()`, a structured record with a category and an explanation. I unwrap the record and then each field:

```java
response.stopDetails().ifPresent(details -> {
    details.category().ifPresent(category -> System.out.println("Category: " + category));
    details.explanation().ifPresent(explanation -> System.out.println("Explanation: " + explanation));
});
```

*If `claude-fable-5-2` refuses, does another model take over automatically?*

No. Refusal fallbacks are opt-in, and a refused request sent without them simply stops. For that reason new Claude Fable 5.2 code should include the server-side `fallbacks` parameter by default. It is a beta feature, sent on the beta messages call with the header `server-side-fallback-2026-07-01`.

*What does that look like on the builder?*

On the beta `MessageCreateParams.builder()`, I call `.fallbacksDefault()` and add the header with `.addBeta(AnthropicBeta.SERVER_SIDE_FALLBACK_2026_07_01)`.

*Suppose the team wants to choose the fallback model.*

Then I replace `.fallbacksDefault()` with an explicit list and keep the same beta header:

```java
.fallbacksOfFallbackParams(List.of(
    BetaFallbackParam.builder().model(Model.CLAUDE_OPUS_4_8).build()))
```

*Last one. You deploy through a provider that has no server-side fallback support.*

The request parameter is not the tool there. The Java SDK offers `BetaRefusalFallbackInterceptor`, which works on the client side and is meant for providers that lack server-side support.